Whether Anthropic or Google manages the deployment makes no difference to which models have classifier refusals on Google's cloud. A classifier refusal is a Messages API response with `stop_reason` equal to `refusal`, returned after a safety check declines the request. It is available on Claude Fable 5.2, 5.1 and 5, on Claude Mythos 5.2, 5.1 and 5, on Claude Opus 5.6, 5.5 and 5, on Claude Sonnet 5.6 and 5.5, and on Claude Haiku 5.5. Those twelve models apply to the Anthropic managed and Google managed forms of Claude Models on Google Cloud.